**Reading Claude Console signals for MCP tunnels**

The Claude Console reports the state of an MCP tunnel (research preview; it routes traffic to MCP servers in your private network) through several labels. Here is what each means and what to do.

**A certificate upload is rejected.** The **Add certificate** window on the tunnel's detail page accepts pasted PEM or a `.pem`, `.crt`, or `.cer` file. It turns away private-key material and any content that is not a `BEGIN CERTIFICATE` block, and the file cannot exceed 8 kB. On success, the list shows the certificate's fingerprint and expiry.

**A Revoked badge on a certificate row.** Revoked CA certificates are kept in view. The badge is the normal result of a no-downtime rotation, which uses the tunnel's two active slots: add the new certificate beside the old, redeploy your proxy with the new key pair, verify traffic, and click **Revoke** on the old one.

**Connect or Needs vault on an MCP server card.** These appear while creating a Claude Managed Agents session. Because the tunnel does not authenticate to the upstream server, OAuth or bearer-token servers need a credential stored in a vault. **Connect** lets you save one. With **Needs vault**, go to **Credential vaults** and add a vault that has a credential for the URL on the card's **Resolves to** line. An unauthenticated server needs neither action.

**A warning that the environment blocks MCP servers.** Click **Edit environment**, which opens a new browser tab. Under **Networking**, put the host from **Resolves to**, for example `wiki.abcd1234.tunnel.anthropic.com`, in **Allowed hosts**. The recommendation is to keep **Allow MCP servers** unchecked. Click **Save** and return to the dialog box.